**Two questions before opting in to an extra browser capability**

Does your executor implement it, and does this task need it? Both answers should be yes before an optional member of the Claude API's browser use tool (`browser_toolset_20260801`) is turned on. Log access exposes Claude to more content that pages control, and not every automation stack can produce it, which keeps `read_console` and `read_network` off. Uploading files and running scripts give a manipulated page more to steer, which keeps `file_upload` and `javascript_exec` off. Opting in happens per member, for example `"configs": {"file_upload": {"enabled": true}}`.